You can't decide which tool comes last inside an MCP toolset, yet a prompt caching breakpoint for that toolset has to land on its last tool. The Claude API resolves this on your behalf. Mark the set as a whole, and once the set is expanded into individual tools, the breakpoint is applied to the final one. In practice, that means writing `cache_control` with the value `{"type": "ephemeral"}` on the `mcp_toolset` entry.